Redact a Memory Version is an operation in the Claude Memory Stores beta API. It is a POST request to the version's path with `/redact` added at the end:

```
POST /v1/memory_stores/{memory_store_id}/memory_versions/{memory_version_id}/redact
```

The URL names both the memory store and the specific memory version being redacted.